Weighing privacy laws and regulations worldwide alongside what customers need is how Anthropic says it deals with data privacy and security. The company uses the word "holistically" for this way of working. A person who wants to know Anthropic's position on GDPR (the General Data Protection Regulation) or a related issue gets this holistic approach as the company's stated answer in the Anthropic Privacy Center.